**I'm new to this and have never put anything online. If I use the Macaly Cloud plugin, what do I do and what does Claude do?**

Your part is to describe what you need. Macaly Cloud connects Claude to the hosting, databases and tools required to build and run websites and web apps, so Claude can take the description and create the site or app. Claude can also save the project's data in a database and publish the result at a URL that you can share with other people. A first request could be as short as "Build a website for my business and publish it."